**I'm new to this. What messages do I actually need to write to make a mode that turns on, stays on, and turns off?**

Three. An orchestration mode is a session-level switch that has Claude fan work out to parallel subagents by default. Anthropic's Python example for the Claude API drives it with mid-conversation system messages (check that your model and platform support them):

- `MODE_ENTER` is the full mode text, sent when the mode is entered.
- `MODE_REFRESH` is a one-line refresher, sent every `TURNS_BETWEEN_REFRESHERS` user turns while the mode is on.
- `MODE_EXIT` is the notice sent when the mode is turned off.

A counter, `_turns_since_reminder`, goes up by one on each user turn. It returns to zero whenever the entry text or a refresher goes out, so the interval is measured from the most recent of those two messages.